Last week Tomás moved from the payments team to the mobile team and was removed from the payments Slack channel. His agent had been following that channel for a month, and the workspace administrator wants to know whether messages will keep flowing to it.

SEP-3415, the Model Context Protocol (MCP) Events extension proposal created 2026-10-05, addresses access that changes after a subscription begins. At delivery time the server SHOULD periodically re-verify the subscriber's permissions. If access has been revoked, as when a user is removed from a Slack channel, the server terminates the subscription with the termination signal for its delivery mode (poll, push or webhook).

The administrator should keep in mind that this re-check is a SHOULD and is periodic. It is separate from the permission check at subscribe time, which is a MUST when the caller is authenticated.